Before recommending an e-signature add-on to his colleagues at a recruiting agency, Anselm, who looks after the team's software, wants to see exactly which operations it offers inside Claude. The marketplace listing for the Jotform Sign plugin answers with its Tools list, which names eleven tools:

```
create_sign_document
display_sign_document
edit_sign_document
update_sign_document_content
get_signers
update_signer
get_signing_status
send_for_signature
list_submissions
mcp_app_request
search
```

Four of the names refer to the sign document itself, and two refer to signers. The remaining five are get_signing_status, send_for_signature, list_submissions, mcp_app_request and search. Anselm can compare this list with what his recruiters need from Jotform Sign, such as creating an employment contract and sending it for signature.